**Shared credentials, separate IAM roles**

Application Default Credentials and other Google Cloud credentials work with both Claude offerings on Google Cloud. Access, though, is granted per offering, each through IAM roles of its own:

- Claude Models on Google Cloud (Anthropic managed): `roles/claude.admin`, `roles/claude.user`, `roles/claude.viewer`
- Claude Models on Google Cloud (Google managed): Agent Platform IAM roles